**Inviting an email address that the organization already knows**

Sending an invitation to someone who is already a user in the organization fails with HTTP 400, and so does sending one to an address that has an invite still pending. The Claude API distinguishes the cases for `POST /v1/organizations/invites` through `error.details.error_code`. An existing user yields `already_member`, with the user named in the message. An outstanding pending invitation yields `invite_already_exists`, whose message identifies the invite in question.